Retention in a child organization drops a local session's oldest inference calls and leaves the newer ones. For that reason the Claude Compliance API's record of the most recent retained call is not changed by the retention boundary until the whole session has aged out, whereas the first-call time in `created_at` can move. The last-call time is held in `updated_at`. It is expressed in UTC using RFC 3339 and is never earlier than `created_at`.